Departments that fund their own claude.ai projects create two questions at month's end: what each project spent, and which code pays for it. A Claude Enterprise organization answers the second by labeling its projects, say with the key `cost_code` and the value `CC-4410`. Such a label is called a project tag. Both answers then arrive together in one report from the Usage and Cost Analytics API, using its beta grouping by project and project tag.